Priya is building an on-call agent that should wake up whenever a P1 incident opens. She assumed that asking the server to keep her callback registered for an hour settled the matter, so she hard-coded an hourly renewal.

The Model Context Protocol (MCP) Events Extension, SEP-3415 (created 2026-10-05, status Final), treats that lifetime as a negotiation. In webhook delivery, the client registers an `https` callback URL with `events/subscribe` and the server POSTs signed events to it. Every such subscription gets its lifetime at subscribe time. The client only suggests one through `ttlMs`. The server decides, and the `refreshBefore` timestamp in its response is authoritative.

```jsonc
// in the request params
"ttlMs": 3600000

// in the response
"refreshBefore": "2026-02-19T16:30:00Z"
```

Priya's renewal timer should follow `refreshBefore`, not the hour she requested.